Aiko, a release engineer, trimmed the permissions in her team's Claude workflow to the ones she recognized. Since then, each run fails while signing in to the company's cloud account, although the secrets haven't changed.

The line she removed was `id-token: write`. A Claude Code GitHub Actions workflow that uses Amazon Bedrock, Google Cloud's Agent Platform or Microsoft Foundry authenticates with an OpenID Connect (OIDC) token, which the cloud provider exchanges for credentials. GitHub requires the `id-token: write` permission before it issues that token. Aiko opens her workflow file, `.github/workflows/claude.yml`, and restores the block used in Anthropic's example workflows for all three providers:

```yaml
permissions:
  contents: write
  pull-requests: write
  issues: write
  id-token: write
```

Alongside the token permission, the examples grant write access to contents, pull requests and issues.